A freelance developer building a booking tool for a yoga studio opens Zoom's permission list and finds two styles of name for what looks like the same thing. One has three parts and the other has four, and she wonders whether one of them has been retired.

Neither has. The OAuth skill of the partner-built Zoom plugin, in Anthropic's knowledge-work-plugins repository on GitHub, explains that Zoom OAuth uses scopes to limit API access, and that two scope types exist. Classic scopes look like `meeting:write:admin`. Granular scopes are the newer type and look like `meeting:write:meeting:admin`, with an extra part naming the specific kind of data. The skill lists both types as active, so her booking tool can be built on either style. The difference between them is how narrowly they describe what the app may do.